**Decision guide: which Ngrok Agent Skills skill fits the question?**

The Ngrok Agent Skills plugin for Claude is made up of six skills: `receive-webhooks`, `provision-sandbox-access`, `ngrok-surfaces`, `ngrok-setup`, `ngrok-engine` and `expose-localhost`. The questions below point to four of them, following the descriptions in the plugin's marketplace listing.

**Is the question about how ngrok itself works?**
Turn to `ngrok-engine`, the reference for ngrok's traffic model. It addresses what an endpoint is and what happens to traffic at the edge. Agent, cloud and internal endpoint types are covered, as are bindings and protocols (HTTP, TLS, TCP).

**Is the goal clear, but not how to express it in the tools at hand?**
That calls for `ngrok-surfaces`. A surface is the tool through which someone works with ngrok, and this skill shows how to apply an endpoint and Traffic Policy on whichever one the user is in. The agent CLI and `ngrok.yml` are included, and so are the Go, JavaScript, Python and Rust SDKs.

**Does each sandbox, container, device or tenant need an endpoint of its own?**
Choose `provision-sandbox-access`. It gives every such workload an isolated ngrok endpoint, and the provisioning happens programmatically, at runtime, from a control plane.

**Must events from an outside provider reach a service that stays private?**
Use `receive-webhooks`. Inbound webhooks, the requests that providers like Shopify, Slack, Twilio, GitHub or Stripe send when something happens, are received and verified. They are then delivered to a local or private service, and that service is not exposed to the public internet.